Dagster+ MCP is a Claude marketplace plugin for working with a Dagster+ deployment, and seven of its 24 listed tools deal with alert policies:

```
create_or_update_alert_policy
delete_alert_policy
get_alert_policy
get_alert_policies_as_document
get_alert_policies_for_job
get_alert_policy_notifications
list_alert_policies
```

The plugin's listing mentions creating alert policies directly from the conversation with Claude as one of the actions a user can take after investigating.